**How many responses were removed with a survey**

Deleting a closed in-app survey is permanent and removes all of its collected responses as well. When an organization admin does this, the Claude API's compliance feed at `GET /v1/compliance/activities` reports how many submitted responses went with it in the numeric field `response_count`. The survey itself is identified by `survey_id`. Look for these fields on the activity type `claude_survey_deleted`.